**Ready-made skills for operations work in Claude**

Someone who manages vendors, documents processes, handles change management, plans capacity or tracks compliance does not have to build Claude skills from nothing. A packaged set of operations skills already exists for this kind of work, including `/risk-assessment` for operational risks, and it is intended as a place to begin. That package is the Operations plugin, which a user adds to Claude.